A head of litigation has five minutes between meetings and wants the state of a newly charted claim without opening a workbook. After writing a chart, the /claim-chart skill from Anthropic's claude-for-legal repository (litigation-legal plugin) has Claude give a one-screen readout. It covers:

- the claims, counts or patent claims, the targets, the jurisdiction and the phase;
- elements charted, with counts of supported/mapped, partial, disputed, gap / needs-evidence and not-found;
- the gap list in civil mode or the needs-evidence list in patent mode, which the skill treats as the priority list;
- where the output files are.

The readout includes a reminder that every cell is a lead, and that the chart is a draft, not a contention, brief or order of proof. With little time, the gap or needs-evidence list is the part to read first.